**Q: I'm building a dropdown for an internal admin tool that changes people's roles in our Claude workspaces. I was going to offer just admin and user. Are there other options?**

Your dropdown can offer five. The Claude API's beta Update Workspace Member endpoint, which changes a User's role in a Workspace, accepts these values for its `workspace_role` body parameter:

- `"workspace_admin"`
- `"workspace_billing"`
- `"workspace_developer"`
- `"workspace_restricted_developer"`
- `"workspace_user"`

Every value begins with the `workspace_` prefix, so the admin and user options you planned map to `"workspace_admin"` and `"workspace_user"`. The parameter's type is `BetaWorkspaceRole`. Whichever value is selected goes in the JSON body of a POST to `/v1/organizations/workspaces/{workspace_id}/members/{user_id}`.